**Annotated script: a workspace for each product launch**

A team on Claude Platform opens a fresh workspace (a separate compartment for keys, members and resources) for each launch and closes the previous one. The script uses the Anthropic Python SDK against the Admin API.

```python
import anthropic

client = anthropic.Anthropic()                                            # A

workspace = client.organization.workspaces.create(name="Production")      # B
print(f"id: {workspace.id}, name: {workspace.name}")

for workspace in client.organization.workspaces.list(
    limit=10, include_archived=False
):                                                                        # C
    print(f"{workspace.id}: {workspace.name}")

old = client.organization.workspaces.archive(
    "wrkspc_01JwQvzr7rXLA5AGx3HKfFUJ"
)                                                                         # D
print(f"id: {old.id}, archived_at: {old.archived_at}")
```

**A.** Credentials come from the environment: an Admin API key in `ANTHROPIC_API_KEY`, or an `org:admin` access token in `ANTHROPIC_AUTH_TOKEN`. The key wins when both are set, in the SDK and in the `ant` CLI alike, so a token takes effect only after the key variable is unset.

**B.** The returned object supplies the new workspace's `id` and `name`. Only organization admins can create workspaces.

**C.** The loop covers every page of non-archived workspaces, because the SDK fetches pages automatically and `limit` is a page size. The default workspace, which every organization has, is absent from the printout: List Workspaces returns it only with `include_default=true`. Its ID can also be read from the **ID** column at `platform.claude.com/settings/workspaces` in the Claude Console.

**D.** This line is permanent. Within seconds of archiving, every Developer API key created for that workspace is archived too, and keys scoped to the organization lose the ability to act there. The default workspace cannot be archived, and archiving the Claude Code workspace stops members from signing in to Claude Code through Console billing.